**Field reference: what in `usage` affects a Claude API bill**

| Field | Use in pricing |
| --- | --- |
| `input_tokens` | Uncached input, at the input price |
| `cache_creation.ephemeral_5m_input_tokens` | 1.25x the input price |
| `cache_creation.ephemeral_1h_input_tokens` | 2x the input price |
| `cache_read_input_tokens` | The model's own cache-read price |
| `output_tokens` | The output price |
| `speed` | Fast mode rates apply when it is `"fast"` |
| `iterations` | Summed in place of the totals under the advisor tool or compaction |

This Python SDK snippet combines the first five, with prices per million tokens. Both write counts fall back to 0 when `cache_creation` is absent.

```python
import anthropic

response = anthropic.Anthropic().messages.create(
    model="claude-opus-5-5",
    max_tokens=1024,
    messages=[{"role": "user", "content": "Name three sorting algorithms."}],
)
usage = response.usage
input_price, read_price, output_price = 4.00, 0.20, 20.00  # Claude Opus 5.5

created = usage.cache_creation
w5m = created.ephemeral_5m_input_tokens if created else 0
w1h = created.ephemeral_1h_input_tokens if created else 0

dollars = (
    input_price * (usage.input_tokens + 1.25 * w5m + 2.0 * w1h)
    + read_price * (usage.cache_read_input_tokens or 0)
    + output_price * usage.output_tokens
) / 1_000_000
```

**Where fixed prices fall short.** Claude Haiku 5.5 has long context pricing, so choose its rates from each request's prompt length, with cached reads and writes counted in.

**Where top-level totals fall short.** The advisor tool (beta; it lets the running model consult another model) and compaction report some tokens only in `usage.iterations`. Add up that field, and apply the advisor model's rates to `advisor_message` entries.

**A health signal.** Agent loops should draw most of their input from cache. A `cache_read_input_tokens` value dwarfed by `input_tokens` plus `cache_creation_input_tokens` calls for two checks: whether prompt caching is engaged, and whether the prefix differs from one request to the next.